**`data/tunnel-domain` is deleted. I've seen two versions of the setup command. Which one do I want?**

That depends on whether you hold a setup token for the correct tunnel. On a Claude Enterprise MCP tunnel with Docker Compose and a setup-issued server certificate, run one of these on the first host, from the deployment directory, immediately after removing the stored domain.

Without such a token, run only:

```bash
docker compose run --rm -T setup
```

With one, use this and paste the token at the prompt:

```bash
(
  printf 'Setup token: '; read -rs API_TOKEN; echo
  export API_TOKEN
  docker compose run --rm -T -e API_TOKEN setup </dev/null
)
```

If setup fails, correct the error and repeat the command. A research preview tunnel must be on release 3.0.0 or later.